**Agent tools in the self-hosted Claude Managed Agents Compose stack**

Agent tools in the Docker Compose stack of self-hosted Claude Managed Agents run in containers on the Docker host, the same machine that runs the server, database and workers. Because the tool calls execute there, the stack belongs on a machine that holds nothing you need to protect. The stack is for development rather than production.